**Q: ClassDojo grew by selling to school districts first, right?**

No, it took the opposite route. Tom Pryor, Head of Product at ClassDojo, said that unlike most education companies, ClassDojo "started small—one teacher and classroom at a time." It did not go top-down to districts. It built a simple, helpful communication app that teachers, kids and families could begin using right away. Anthropic's case study on ClassDojo's use of Claude says this grassroots growth gave the company a deep understanding of what classrooms need and earned the trust of millions of users, and it calls those things essential for introducing AI responsibly.